Marisol writes grant summaries and does most of her work in ordinary Chat conversations. Her agency gave everyone a package that adds skills to Claude, and those skills work when she uses Cowork, but in Chat on her older laptop they are absent.

The package is a plugin, which in Claude Desktop for Claude for Government is a bundle that adds capabilities such as skills, slash commands, sub-agents, and hooks in one step. Plugins work in Cowork and in Code. Skills from the organization's plugins also work in Chat, but only on Claude Desktop 1.44121.4 or later. Marisol should check which version her laptop runs. If it is earlier than 1.44121.4, she can use the plugin in Cowork or Code, and she needs version 1.44121.4 or later to use its skills in Chat.